**Q: I've always used typed constants over raw strings in Java. Do I have to wait for an SDK release before I can call a newly launched Claude model?**

You don't. The typed `Model.*` constants in the Anthropic Java SDK lag behind model launches, so a new model may have no constant yet. `MessageCreateParams.builder()` also has a `.model(String)` overload, and it works for every model id:

```java
import com.anthropic.models.messages.MessageCreateParams;

MessageCreateParams params = MessageCreateParams.builder()
    .model("claude-opus-5-6")
    .maxTokens(16000L)
    .addUserMessage("Suggest a name for a bakery.")
    .build();
```

This example selects Claude Opus 5.6 by passing its id as plain text. A missing constant therefore doesn't block the request; the string form covers it.